# How to hide one credential file and mask another in Claude Code

This procedure uses the `sandbox.credentials.files` setting so that Claude Code's sandboxed commands cannot read your PostgreSQL password file, while `gh` requests to GitHub still carry the real credential.

1. **Open user settings.** The key is unset by default and can go in any settings file, but Claude Code drops `mask` entries from project `.claude/settings.json` and local `.claude/settings.local.json`. Use `~/.claude/settings.json`.
2. **Add one object per file.** Each object has a `path` and a `mode`. Write paths with the same prefixes as the `sandbox.filesystem.*` settings.
3. **Pick the mode.** `"deny"` blocks reads of the path inside the sandbox. `"mask"` gives commands on Linux and WSL2 a sentinel (placeholder) copy, and the sandbox proxy puts the real value into outbound requests. On macOS a masked file is unreadable inside the sandbox.
4. **Enable substitution.** It runs only through the sandbox proxy, so set `sandbox.network.tlsTerminate`. For plain-HTTP test networks, use `allowPlaintextInject`.
5. **Limit the destination.** Put `injectHosts` on every `mask` entry, since without it the real value can go to any allowed host. Each listed host must also be allowed by `sandbox.network.allowedDomains`, and ports are ignored when matching.

```json
{
  "sandbox": {
    "credentials": {
      "files": [
        { "path": "~/.pgpass", "mode": "deny" },
        { "path": "~/.config/gh/hosts.yml", "mode": "mask", "injectHosts": ["api.github.com"] }
      ]
    },
    "network": {
      "tlsTerminate": {},
      "allowedDomains": ["api.github.com"]
    }
  }
}
```

With this file, `~/.pgpass` is hidden and the `gh` hosts file is masked, with the real value substituted on requests to `api.github.com`. These entries combine with others, because Claude Code merges the `files` arrays from every settings scope that the session loads.